Having Claude or another AI pose questions lets a student examine things only they know: which skills they like using as opposed to merely possessing, what success means apart from a job title, and how different careers might match their values. The AI can also probe what drains or energizes them and whether they would trade salary against flexibility or stability against growth. Claude Academy's AI Fluency for Students course calls this "Self-reflection with AI guidance" in its lesson "AI in career planning."